A sign-in on a remote MCP (Model Context Protocol) server controls who can use the tools it gives Claude. Without one, the server accepts requests from anyone who has its URL. For a server that books meeting rooms, that means any person holding the URL could make bookings. Add the sign-in before real users connect to the server.